Before a meeting with his business partner, a landscaping contractor wants to know whether the firm spent more this spring than last spring, and how much customers paid in each season. The figures are in Zoho Books, his accounting software.

The Zoho Books plugin in the Claude marketplace covers this kind of question. Its listing describes a feature called "Get answers from your data": once Zoho Books is connected to Claude, a user can ask about invoices, customer payments, expenses, quotes, and orders for any period, and can compare figures across periods. The contractor could ask in the chat for expenses and customer payments for this spring, then ask for a comparison with the same months a year earlier. The answers come from his own accounting data, and he does not have to open each record manually.